# Four wrong assumptions about scheduled deployments

Developers who start using scheduled deployments in Claude Managed Agents (beta) often expect behavior that the feature does not have. A scheduled deployment starts agent sessions on a cron schedule and logs each attempt as a deployment run. The four assumptions below are all false.

**"Editing the agent changes what the schedule runs."** A deployment is tied to one version of its agent and stays on that version after the agent is edited. Adopting the newest version takes an explicit step: update the deployment and send the same agent ID again in `agent` (spelled `Agent` in the C# and Go SDKs).

**"A rate-limited trigger is retried a few moments later."** When session creation hits a rate limit, the platform writes a run with the error type `session_rate_limited_error` right away and makes no retry. The next attempt is simply the next scheduled occurrence. Rate limits on the API calls made inside a session are a separate matter, and the session deals with those itself.

**"Unpausing catches up on skipped work."** Triggers that fell inside a pause are never backfilled. Suppose an hourly deployment is paused for six hours and then resumed with the Python SDK:

```python
client.beta.deployments.unpause(deployment.id)
```

The schedule picks up at its next occurrence, and the skipped hours produce no sessions.

**"Removing the creator's cloud access stops the schedule."** On Claude Models on Google Cloud (Anthropic managed), revoking the Google Cloud access of the person who created a deployment leaves that deployment running. Pausing or archiving it is what stops it.